**Claude Dashboards and BI tools**

Claude Dashboards, the beta feature in which Claude builds dashboards from company data, works alongside business intelligence (BI) and analytics tools. When a question needs deeper analysis, the user can send the dashboard from Claude straight to Amplitude, Grafana, Hex, Mixpanel, Omni, Perplexity, PostHog, or Sigma and pick up the analysis there. Anthropic's October 8, 2026 announcement listed Databricks Genie, Looker, monday.com, and Tableau as coming soon.